**Troubleshooting: OAuth through MCP Tunnels with an allowlisted auth server**

**Situation.** Your OAuth authorization server accepts only allowlisted source IPs, and you use the split-endpoint setup of MCP Tunnels (private beta). In that setup, Claude's backend reaches the auth server through an `auth` route on the MCP Gateway, while the browser-facing `/authorize` endpoint stays on your existing hostname. The connection still fails.

**Check 1: the MCP server's protected resource metadata.** The MCP server must name the tunnel issuer, not the allowlisted host. Its `/.well-known/oauth-protected-resource` should return:

```json
{
  "resource": "https://mcp.<tunnel-id>.tunnel.anthropic.com",
  "authorization_servers": [
    "https://auth.<tunnel-id>.tunnel.anthropic.com"
  ]
}
```

**Check 2: IP validation.** "IP validation failed" in the gateway logs means that an upstream resolved to an address outside `upstream.allowed_ips`. This field lists the CIDR ranges that the gateway may connect to, and it defaults to the RFC 1918 private ranges. Resolve the auth server's hostname with `dig +short`, and if the address is legitimate, add its range. The setting `upstream.disable_ip_validation` (default `false`) switches validation off entirely, and that validation is the gateway's SSRF protection. The recommended practice is the smallest ranges that cover your servers.

**Check 3: upstream TLS.** If a route points to an `https://` URL, the gateway needs at least one way to validate the upstream certificate. Set `upstream.tls.ca_file` to a CA bundle (it has no default), or set `upstream.tls.include_system_cas` to trust the system bundle (it defaults to `false`).

```yaml
routes:
  mcp: http://your-mcp-server:8080
  auth: https://your-auth-server:8443
upstream:
  allowed_ips:
    - 10.0.0.0/8
  tls:
    include_system_cas: true
```

Apply configuration changes with `helm upgrade` or `docker compose restart mcp-gateway`.